So that a user can check a reference image against what they meant, and not have to work out how Claude read the request, Claude describes the picture in a single brief caption. "mom standing center, phone in selfie pose, mural behind" is the sample wording. The caption accompanies the image itself, shown during a pause that follows each Nano Banana edit bound for a Seedance video render. This instruction appears in the QuickDesign skill, part of the anthropics/claude-plugins-community repository.